Priya maintains a service that pulls live audio out of her company's Zoom calls. This morning nothing is coming through, and she has a demo in an hour. She wants to rule out the usual suspects before she starts reading logs line by line.

A checklist for that moment is the RTMS 5-Minute Preflight Runbook, which covers Zoom RTMS, described in it as backend-first media ingestion. The file is `skills/rtms/RUNBOOK.md` in the partner-built Zoom plugin of the GitHub repository anthropics/knowledge-work-plugins. Its instruction is direct: "Use this before deep debugging. It catches the highest-frequency RTMS issues fast."

Priya can work through its eight parts in order: the architecture assumption, event-triggered kickoff, product-specific IDs, webhook handling, connection and heartbeat, media subscription and gating, quick probes, and a fast decision tree that maps symptoms to likely causes.